Scattered through a travel-booking chatbot are a dozen stopwatch print statements, added by an engineer trying to see why Claude API replies lag. They run on every production request, and nobody remembers which ones can be deleted.

Timing code added to profile latency has a better home. It belongs in the eval's runner, the program that feeds test tasks to the application and scores the quality of its answers. Where the application has no logging of its own, the timing code goes behind a flag, so that it can be switched on for measurement.

The runner is a natural place because a change counts as a win only when the eval shows that quality held and a measurement shows that the wait fell on this workload. The engineer moves the timers there and times the current setup beside each change, on the same tasks, within one run.